Computer use on Claude Platform is the tool for desktop automation: Claude takes screenshots and operates the mouse and keyboard autonomously. Anthropic defines it as a client toolset, which means Anthropic specifies the tools while the client runs them. No click or keystroke is executed on Anthropic's side. Each call that Claude makes is carried out by the developer's application, inside an environment that the developer controls.